**What is `workos_event_id`? It showed up in a Compliance API activity and nobody here recognizes it.**

It is one of the key fields of the `scim_directory_sync_actor` actor type in the Activity Feed. That type appears when an identity provider, such as Okta, Microsoft Entra ID, or JumpCloud, pushes a change through SCIM directory sync. Alongside `workos_event_id`, the actor carries `directory_id` and `idp_connection_type`. The last of these takes values such as `OktaSCIMV2` and `AzureSCIMV2`. Those two are examples, and the field is nullable, so your code should accept other values and `null`. The activity you found came from your identity provider's directory sync.